**Misusing HTTP 400, according to the fhir-developer skill**

Anthropic's fhir-developer skill, in the Claude for Healthcare plugin, names two situations where returning HTTP 400 from a FHIR API is a common mistake. The first is an ETag mismatch on a request with an If-Match header, which should produce `412 Precondition Failed`. The second is an invalid enum value, meaning a value outside a field's allowed set, which should produce `422 Unprocessable Entity`. The skill also assigns 422 to requests that lack required fields.